On-call duty at a tide-forecast service rotates weekly, and an engineer wants a scheduled workflow to promote the incoming person to administrator of the company's Claude organization and drop the outgoing one. The workflow already manages other settings using keyless sign-in from CI.

Keyless sign-in here is Workload Identity Federation (WIF), where a JWT from a registered identity provider mints a federated token. Such a token acts as a service account, a non-human identity, whereas a token from a person's own login acts as a user, and the two carry different permissions. A federated token cannot invite, change or remove admins of the organization, so the rotation step has to come out of this workflow.

With the `org:admin` scope, the workflow can still use the Claude Admin API to manage federation configuration, including rules scoped `workspace:developer` or `workspace:inference`.